**Claude Tag weekly campaign metrics digest**

Claude Tag, which a team uses by mentioning @Claude in Slack, can schedule a weekly campaign metrics digest in a channel. A single message sets up the recurring report, so nobody has to request the numbers again each week. The digest depends on a data warehouse connection, such as BigQuery or Snowflake, because that connection runs the queries behind the metrics. Asking `@Claude what can you access from this channel?` shows whether the channel has one, and an admin can add the connection if it is missing.